Priya, an operations analyst at a furniture company, spends Monday mornings feeding an AI assistant one question at a time. She asks for a summary, waits, pastes the answer into a document, asks for the next piece, and fixes the formatting herself. She would rather hand over the whole job.

Claude Cowork is built for that handoff. It brings Claude's agentic capabilities, meaning the ability to carry out a task through many steps, to Claude.ai and the Claude Desktop app for knowledge work beyond coding. Instead of responding to prompts one after another, Claude takes on a complex, multi-step task and executes it on her behalf. Priya delegates the work and comes back to a polished deliverable, such as a formatted document, organized files, or synthesized research. Cowork requires a paid Claude plan, and work on her local files requires the desktop app.